Several environments can exist side by side in Claude Managed Agents, each tuned to one use case. An environment is a reusable configuration template for containers in Anthropic's infrastructure, so it is defined once and referenced by many sessions. One might hold the package set for data visualization, while a second holds the package set for web development. The `environment_id` given at session creation decides which of them a particular session uses.